`dispatcher.retentionDays` is the setting in the sandbox values files that controls idle cleanup, the deletion of idle sessions' `/workspace` files, for self-hosted Claude Managed Agents on Kubernetes. A rollback sets it to `0`. To re-enable cleanup later, return it to the values that you wrote down, editing the running release's files. Then run the sandbox chart's `helm upgrade` from that release's archive once per environment, with each environment's own Helm release name, namespace, and values file:

```bash
helm upgrade cma kubernetes/chart --namespace cma -f cma-values.yaml --wait
```